`mcp_servers` and `tools` are the two parameters that a request using the Claude API's MCP connector (beta) must send together. `mcp_servers` is an array of definitions for connecting to remote MCP servers:

```json
[{"type": "url", "url": "<server URL>", "name": "<server-name>", "authorization_token": "<optional>"}]
```

`tools` has to include an entry that refers to the server by its name:

```json
[{"type": "mcp_toolset", "mcp_server_name": "<server-name>"}]
```

The `authorization_token` field is optional.